**Q: New here. I want my freeform agent in the Agent SDK workshop to draw on a few articles I wrote. What format should they be in?**

Use the `knowledge` tool category. In the freeform breakout of Anthropic's Agent SDK workshop (anthropics/agent-sdk-workshop), that category reads `knowledge_base.json`, `documents.json`, or both, from the directory `02-breakouts/freeform/data`. Either file holds a JSON array, and every object in the array has the same four fields:

```json
[{"id": "...", "title": "...", "body": "...", "tags": ["..."]}]
```

Make one object per article, with `id`, `title` and `body` as strings and `tags` as an array of strings. You don't need both files, since one of the two is enough.